A contractor named Felix runs the tests for a Postgres-backed conversation store and sees the behavioral checks reported as skipped. For the reference Postgres session-store adapter in the Claude Agent SDK for TypeScript, that's the normal result without a database. Its conformance tests, which check the `SessionStore` behavioral contracts, are live-only because Postgres has no in-process mock comparable to `ioredis-mock`. They skip automatically unless `SESSION_STORE_POSTGRES_URL` is set. Felix starts a container and points the tests at it:

```bash
docker run -d -p 5432:5432 -e POSTGRES_PASSWORD=postgres postgres:16-alpine
cd examples/session-stores/postgres
npm install
SESSION_STORE_POSTGRES_URL=postgresql://postgres:postgres@localhost:5432/postgres \
  npm run test:live
```

Each run creates a table with a random suffix and runs `DROP` on it at teardown, so he has no test table to remove by hand. The adapter is reference code, unpublished on npm and not maintained for production.